Listing faxes, getting a fax or its report or thumbnail, deleting a fax and updating faxes in bulk each correspond to a named tool in one Claude plugin. In that order, the names are `list-faxes`, `get-fax`, `get-fax-report`, `get-fax-thumbnail`, `delete-fax` and `bulk-update-faxes`. For files, the same plugin offers `get-file` and `get-file-page`. All eight are listed for Fax.Plus in the Claude marketplace.